**What comes back when I get an External Storage?**

*Before I write parsing code, what top-level fields does the Claude API return for a single External Storage?*

A 200 response from the beta endpoint `GET /v1/organizations/external_storage/{external_storage_id}` is a `BetaExternalStorage` object, which describes a bucket in your organization's own cloud account that Anthropic writes inference data to. The documented example response shows nine top-level fields: `id`, `created_at`, `display_name`, `provider_config`, `setup_template_version`, `status`, `type`, `updated_at` and `user_profile_id`.

In that example `type` is `"external_storage"`, `id` is `estrg_01SDCCSbTxrXDpWc1phhtcfK`, and both timestamps read `2024-10-30T23:58:27.427722Z`. The `provider_config` and `status` fields are nested objects.